Group-level plugin availability is a Claude Enterprise plan capability: an admin may customize which plugins each group can get. As a result, the plugin catalog one member sees can differ from the catalog shown to colleagues in other groups. Plugins assigned to a member's group appear in chat, in Cowork, and in Claude Code sessions signed in with the same Claude account.